A university IT lead turned on checks for user skills on Monday and expected results for the hundreds of skills that researchers had already saved. Few appeared. One researcher also returned a skill to a version from months earlier, and that produced no scan.

Both observations match how skill scanning works in Claude Desktop on third-party (3P). The scan, in which a model reviews a skill or plugin for signs of malicious content, doesn't reach back to items saved before scanning was turned on. Such a skill or plugin is scanned the next time its user saves it. Going back to an earlier version with **Roll back** doesn't trigger a scan. To get an older skill reviewed, the researcher saves it again, and a **Pass** or **Caution** result then also changes some characters in its text files, such as Windows line endings.